**Editing or archiving a federation rule**

When a federation rule needs changes, Anthropic's beta Organization API takes them at `POST /v1/organizations/federation_rules/{federation_rule_id}`, the Update Federation Rule endpoint. Archiving the rule instead goes to `POST /v1/organizations/federation_rules/{federation_rule_id}/archive`, which is called Archive Federation Rule. Neither endpoint takes an Admin API key, so the request has to carry an `org:admin` OAuth access token.